Turning on the `workflows` setting in an agent's `multiagent` block (`Workflows` and `Multiagent` in C# and Go) enables dynamic workflows, the Claude Managed Agents feature with which an agent writes programs that run many other agents and starts runs of those programs. A beta header is required too, since no model offers the feature outside beta. The developer must send `managed-agents-2026-04-01`.